**Why unclassified transactions can drop out of a swap reprice**

Transactions whose classification is empty, shown as `classification: null`, are left out of a TRES query that uses `tx_Classification_Activity_In`. That filter restricts results to chosen classification activities, such as `["STAKING LOCKUP", "SWAP"]`, while omitting tags keeps all activities in scope. Because of this exclusion, the filter is added only on the user's explicit request in the tres-asc845-swap-reprice-skill, the ASC 845 repricing skill of the TRES Finance plugin for Claude Code.